During a spring tidy-up at a board-game crowdfunding site, someone retired a few resources that looked unused. Since then, the agent that drafts backer updates has failed once and never tried again.

That job is a Claude Managed Agents scheduled deployment (beta header `managed-agents-2026-04-01`). It bundles an agent, an environment, optional resources such as vaults, and a cron schedule. Three unrecoverable errors point to a broken reference:

- `environment_archived_error`: the environment is archived.
- `vault_archived_error`: a vault is archived.
- `vault_not_found_error`: a vault is missing.

With any of them, the trigger records a failed deployment run and pauses the deployment, and `paused_reason.error.type` shows the same error type. The developer first fixes the referenced resource, or updates the deployment to use another one. Unpausing comes after that, here in the Python SDK:

```python
client.beta.deployments.unpause(deployment.id)
```